Half the class was still on problem four when the independent practice time ran out, and a first-year math teacher had to choose between cutting the closing discussion and sending unfinished work home. He wants worksheets that fit the minutes he actually has.

The `k12-lesson-plan-creation` skill, included with Claude for Teachers and published in anthropics/k12-teacher-skills on GitHub, makes that fit a hard requirement. Its output contract tells Claude to size the student work to the class period. The measure is specific: a typical student finishes the worksheet in the minutes its phase allows, where a phase is one timed part of the lesson. If his plan gives a practice phase a set number of minutes, the page for that phase should hold only as much work as a typical student completes in that time.